Once the installation credential was cancelled, a bike-share operator assumed anything done with it had been undone too. Claude Enterprise reaches the fleet-status MCP server through several deployments, one of them currently stopped.

Revoking an MCP tunnel's setup token leaves in place any certificate authority (CA) that the token added, so each token calls for a check:

1. Print the CA fingerprint of every install of the tunnel, counting stopped installs and those sharing a cluster or host. On Helm, use each install's own name and cluster context; on Docker Compose, its own deployment directory.
2. Have an Owner compare the fingerprints with **Certificates** on the tunnel's page in claude.ai.

Two details prevent confusion. An added host uses the CA of its first host, and a forward proxy's CA isn't expected to appear in the list.